**Q: My lead asked me to try agent teams in Claude Code, and honestly I can't picture when several Claudes beat one. What kinds of jobs are they good at?**

They pay off when exploring in parallel adds real value. Four cases are the strongest fit for this experimental feature, in which a lead session coordinates independent Claude Code instances called teammates. In research and review, teammates each look into a different aspect at the same time, then share findings and challenge one another. For new modules or features, every teammate owns a separate piece and stays out of the others' way. In debugging with competing hypotheses, teammates test different theories side by side and converge on the answer faster. For cross-layer changes across frontend, backend, and tests, a different teammate owns each layer.